`efs_edc_20261119` is the `policy` value to pass, with `limit=1`, when asking the Claude API for the newest version of Anthropic's zero data retention (ZDR) eligibility list. The Python SDK sends the required `platform-efs-attestation-2026-11-05` beta itself.

```python
client = anthropic.Anthropic()

page = client.beta.user_profiles.eligibility_lists.list(
    policy="efs_edc_20261119",
    limit=1,
)

for version in page.data:
    print(version.id, version.file.size_bytes, version.file.sha256)
```

Each entry in `data` has the `type` `eligibility_list`, along with `policy` and `created_at`. Beside `data`, the response includes `next_page`.